**Q: Can I tell whether a person or one of our scripts created a plugin? We're on Claude Enterprise and use the Plugins API.**

Yes. Read `created_by` on the Plugin object and branch on its `type`.

A `user_actor` is a member of your organization. It carries `user_id` and `email_address`, and the email address may be null, for example when the person is no longer a member.

```json
"created_by": {
  "email_address": "user@example.com",
  "type": "user_actor",
  "user_id": "user_01WxYzAbCdEfGhJkMnPqRsTu"
}
```

An `api_actor` is an Admin API key, identified by `api_key_id`, in the same form that the Compliance API activity feed uses for that key.

Your code should also handle `created_by` being null, which means no creator is recorded for the Plugin.